`ANTHROPIC_API_KEY`, like `ANTHROPIC_AUTH_TOKEN`, needs to be unset when an Idira Secure Workload Access workload gets answers from Claude but leaves no trace on the Claude Console's Authentication events tab. That pattern means the Anthropic SDK authenticated with another credential and did not use Workload Identity Federation, the mechanism that exchanges the workload's identity token for an Anthropic access token. Clear the two variables and repeat the call:

```bash
unset ANTHROPIC_API_KEY ANTHROPIC_AUTH_TOKEN
```